Fatima works on a museum's visitor-questions agent, and her organization uses Claude through Google Cloud. She signs in with the `gcloud` tool and wants to read the events of one thread in a Managed Agents session.

On Google Cloud (Anthropic managed), the beta List Session Thread Events endpoint lives under `claude.googleapis.com`, with the project and workspace written into the URL:

```bash
curl https://claude.googleapis.com/v1/projects/$ANTHROPIC_GOOGLE_CLOUD_PROJECT/locations/global/workspaces/$ANTHROPIC_GOOGLE_CLOUD_WORKSPACE_ID/invoke/v1/sessions/$SESSION_ID/threads/$THREAD_ID/events \
    -H 'anthropic-version: 2026-10-21' \
    -H 'anthropic-beta: managed-agents-2026-04-01' \
    -H "Authorization: Bearer $(gcloud auth application-default print-access-token)"
```

The location segment is `global`, and the `/v1/sessions/.../threads/.../events` path follows `/invoke`. The bearer token comes from `gcloud auth application-default print-access-token`. Fatima supplies four values: her project, her workspace ID, the session ID and the thread ID.